The `/model` command moves a Claude Code session from Claude Sonnet 4.6 to Claude Sonnet 5.5. It matters on the Pro, Max, and Ultra plans, where Sonnet 4.6 left the model list as of December 17, 2026, because sessions started on Sonnet 4.6 may not have switched automatically. Type the command in the session and choose Sonnet 5.5 from the menu; the change takes effect immediately.

```
/model
```